Control over a single workspace's Claude API usage does not come from the limits that the service configures, because the API enforces those for the entire organization. An organization that wants a restriction at the workspace level can add one of its own. Limits of that kind are called user-configurable limits, as opposed to the service-configured limits that apply organization-wide.